A snow plow dispatch company's engineer sees that a security sign-off ended automatically at 04:12 and searches the surrounding five minutes of change logs for a cause. Nothing turns up.

The search window rests on a wrong reading of the timestamp. In the Activity Feed of Claude's Compliance API, `created_at` on an `org_security_control_attestation_updated` activity has two meanings. The activity records a change to an attestation, the organization's sign-off for a control on the Security posture page. When a person made the change (the `actor` is a `user_actor`), `created_at` is the time of that change. When the change was automatic (a `system_actor`, as with the `lapsed` action), `created_at` is the time at which the change was recorded, which can be later than the change that caused it.

For a `lapsed` activity at 04:12, the engineer should also look at times earlier than the narrow window.